A team building a warehouse inventory assistant in Go wants a small internal tool that connects their Google Cloud bucket to Claude Platform. Before writing it, they need to decide how the tool's environment should supply credentials.

The tool will call the Admin API for customer-owned storage in Enterprise Frontier Safeguards (EFS, in beta), which stores a workspace's Sealed Safety Data in a bucket in your own cloud account. Authentication takes two environment changes: set `ANTHROPIC_AUTH_TOKEN` to an access token with the `org:admin` scope, and unset `ANTHROPIC_API_KEY`.

```bash
export ANTHROPIC_AUTH_TOKEN="your-org-admin-access-token"
unset ANTHROPIC_API_KEY
```

The unset step matters because the SDK sends the API key when it finds both. The token's account must have the admin role. The same two steps apply to the `ant` CLI and to the Python, TypeScript, C#, Go, Java, PHP, Ruby and Rust SDKs.